Every quarter, Fatima audits dozens of services in a monorepo. She launches Claude Code helpers one after another and tracks their progress in a spreadsheet, and she would like the whole sequence to be repeatable.

Dynamic workflows in Claude Code orchestrate many subagents from a script. The scripts are `workflows/*.js` files, written by Claude and saved from `/workflows`. Each saved workflow runs as a `/<name>` command, so a workflow that Fatima saves under the name `audit` runs as `/audit`.

Workflows exist at project or global scope. A script in `.claude/workflows/` can be committed for her team. One in `~/.claude/workflows/` is available across all her projects on the machine and loads at startup when workflows are on. If both places have the same name, the project workflow takes precedence.